**Q: Rollback plan check: if our Claude Opus 5.6 launch goes badly and we revert mid-conversation, the older model keeps the reasoning so far, correct?**

Not correct. Reasoning produced by Claude Opus 5.6 doesn't carry over to any other model. A rollback is no exception, and neither is a refusal fallback, where a request that Claude Opus 5.6 declined is retried on another model. The Messages API drops the thinking blocks that the other model can't read, and doesn't bill for them.

The blocks become useful again if you return: when the conversation switches back to Claude Opus 5.6, the model reads its own thinking blocks again. For that reason, keep sending the full history, including those blocks, while the conversation runs on the older model.